Suppose one team should lose an MCP server in the Claude for Microsoft 365 add-in and in Claude Desktop while everyone else keeps it. In the Enterprise Admin Console, the admin sets a server list without that server in the team's group permission policy. Check overlapping memberships afterward: someone on the team who is in a second group whose policy selects the server still has it. That person loses it in the add-in only if a tool rule applies, either in the server's "Tool policy" or in the permission policy of one of their groups.